When an agent on Claude Platform is short of room in its context window, a cheaper price per token does not help, because the count has to fall. Three approaches lower it: loading tool definitions on demand (tool search), running a chain of tool calls as one script so intermediate outputs stay out of history (programmatic tool calling), and deleting stale `tool_result` blocks (context editing). The fourth tool context approach cuts only the cost on later requests and leaves the number of tokens unchanged. That one is prompt caching.